Subagent delegation, in which a model hands part of a task to another agent, is something Claude Opus 5 does more readily than prior models. It pays off when the work splits into sizeable tracks that are genuinely independent. Applied to small tasks, it multiplies both cost and time. Developers whose agent harness supports subagents have two controls for Claude Opus 5: explicit prompt guidance about which scenarios warrant delegation, or deterministic caps that limit how many agents can be launched.